Two ways of steering output in older Haiku integrations have to go before requests reach Claude Haiku 5.5 through the Messages API. One tunes generation with request settings, and those settings, `top_k`, `top_p` and `temperature`, should be removed. The other writes the beginning of the model's reply as the final entry in `messages` so the model picks up from there. Ending the conversation with a user turn replaces that technique, which is known as assistant prefill.